**Follow-up questions during Create with Claude**

*Claude's asking which connectors my new plugin should use. Not sure yet. Am I locked in?*

You aren't. After you describe a plugin through **Create with Claude** in claude.ai or the Claude desktop app, Claude asks follow-up questions, and which of your connectors the plugin should use is a typical one. You can change any of these answers later, so give your best answer now and keep going. Claude includes the connectors you chose when it assembles the plugin, alongside the skills and commands it writes, and shows the result as a file card for you to save.